# A pairing session on a rulebook chatbot's input costs

Two developers were reviewing a Python service that answers questions about a board game by sending the entire rulebook to `claude-opus-5-6` through the Claude API.

**Ana:** I can't tell what a call costs until after I've made it.

**Ben:** You can get the input side in advance. Count the tokens first, then multiply by the price per token.

```python
count_response = client.messages.count_tokens(
    model="claude-opus-5-6",
    messages=messages,
    system=system
)
estimated_input_cost = count_response.input_tokens * 0.000004
print(f"Estimated input cost: ${estimated_input_cost:.4f}")
```

**Ana:** Is that constant the same for every model?

**Ben:** No. It is $4 per million input tokens, the rate for `claude-opus-5-6`. The reply isn't in that number either, because only input is counted.

**Ana:** Nearly all of my input is the rulebook, and it never changes.

**Ben:** That is the situation prompt caching is for: a large block of context sent again and again. Add one argument at the top level of the call.

```python
response = client.messages.create(
    model="claude-opus-5-6",
    max_tokens=16000,
    cache_control={"type": "ephemeral"},
    system=system,
    messages=messages
)
```

**Ana:** I don't have to mark a particular block?

**Ben:** Not with automatic caching, which is the simplest option. It caches the last cacheable block for you.

**Ana:** So all my requests get cheaper?

**Ben:** The first one is billed at full cost. Subsequent ones cost less, but only for the part that was cached.

**Ana:** How much less?

**Ben:** That depends on the model, since cache reads are priced differently for each. The 0.000004 factor is the standard input rate, so your estimate doesn't show the cache saving.